Someone whose Claude account has been suspended or terminated, and who thinks the decision was a mistake, has a way to challenge it. The first step is to open claude.ai and sign in using the account that was banned. Signing in cannot be skipped, because the form used for the challenge is available only to a logged-in user. That form is the appeal form, and completing it is how a wrongly banned Claude user asks Anthropic to investigate.